**Worked example: setting up a lab pipeline on a Mac with Claude Science**

A researcher asks Claude Science (beta) to set up a colleague's Snakemake pipeline using **Run directly on this Mac**. In that mode, as with remote control, Claude's code runs in a sandbox, which helps protect the Mac by blocking some file names that Mac apps use. Three steps fail with the same message, `Operation not permitted`, and each has its own fix.

1. **The clone.** The repository contains a Mac app, and `git clone` halts when it gets there. She writes, "Get the rest of the repository without the app."

2. **The install.** The pipeline needs PySide6, which `pip` can't install here. She asks Claude to add PySide6 with its packages tool.

3. **The workflow.** Snakemake fails next. Her project folder is called `pipeline.app`, so she switches to a folder whose name doesn't end in `.app`. The workflow also has a `resources` folder, which calls for one edit. This setting:

```
shadow: "shallow"
```

becomes:

```
shadow: "full"
```

After the run, a fourth problem appears: the preview of the resulting figure stays blank. This symptom points to the network. Claude shows previews through `*.claudeusercontent.com`, and a network, a VPN, or security software may be blocking that domain. She has two options, asking her IT team to allow it or moving to another network. She tries a different network first and sends IT the domain name.